**MCP protocol version 2026-07-28 for claude.ai connectors**

Version 2026-07-28 of the MCP protocol became the version that claude.ai connectors negotiate by default on Claude Code installs that fetch no flags. Claude Code 2.1.295 made this change on October 8, 2026. Anyone on such an install who does not want the new default can opt out by giving `MCP_PROTOCOL_NEGOTIATION` the value `legacy`.